Sofia, who keeps a dashboard for an engineering department, wants to show when each pool of agent memory was started and whether it has been retired.

Two attributes cover this in the `anthropic_beta_memory_stores` data source of the Anthropic Terraform provider (public beta), which lists memory stores in `items`. `created_at` is the time the store was created, as an RFC 3339 String. `archived_at` is the time it was archived, also in RFC 3339, or `null` if the store hasn't been archived. A null check tells her which stores are still active. Archived stores are excluded by default, so she sets `include_archived`:

```hcl
data "anthropic_beta_memory_stores" "all" {
  include_archived = true
}

output "retired" {
  value = { for s in data.anthropic_beta_memory_stores.all.items : s.id => [s.created_at, s.archived_at] if s.archived_at != null }
}
```